Removing a whole folder of memory files takes one request in the Claude API memory tool, because the handler is expected to clear the directory and everything inside it recursively. A single file is removed the same way, by naming it in `path`. The command for both is `delete`:

```json
{"command": "delete", "path": "/memories/old_file.txt"}
```

After this request succeeds, a handler following the recommended format `"Successfully deleted {path}"` replies `Successfully deleted /memories/old_file.txt`.